Twenty turns into a cached Claude API conversation, an agent turns out to need one more tool. Since September 22, 2026, a beta has allowed the tool to be introduced through a mid-conversation system message, leaving the `tools` parameter untouched and the prompt cache valid. Schema changes, server tool version upgrades, and adding or removing tools by reference are covered too. All of these are enabled by one beta header, `inline-tools-2026-09-15`.